Roughly 10 matters is the portfolio size above which Claude is instructed to offer counsel a dashboard, and a user's request prompts the offer at any size. The proposed dashboard has three parts: a sortable ledger of matters with status, conflicts check and last-touched date, a timeline of the deadlines ahead, and counts for each risk tier. This instruction is part of the `/portfolio-status` skill in the litigation-legal plugin, found in Anthropic's claude-for-legal repository.